**A colleague told me Zoom has an official telehealth starter for the Video SDK, and also a sample that pushes recordings to S3. Is that true on both counts?**

Your colleague is right about both. Zoom's `VideoSDK-Web-Telehealth` repository is a telehealth starter kit for the Video SDK; note that its name uses capitals, unlike most of Zoom's other Video SDK repositories. The recording sample is `videosdk-s3-cloud-recordings`, which automatically uploads recordings to S3. Both appear as official samples by Zoom in the Video SDK group of `community-repos.md`, the curated repository list in the Zoom plugin from Anthropic's `knowledge-work-plugins` GitHub repository.